A print shop wants Claude to click through the desktop program that queues jobs for its large-format printer. Drafting a per-request estimate, the developer adds one line for tool descriptions and a second line for the system prompt that enables tool use, unsure whether this counts something twice.

The computer use tool fits the task, and it would be counted twice. Declaring `computer_toolset_20260801` with its default members adds about 4,500 input tokens to a request. That amount already covers the member tool definitions and the tool use system prompt, the special prompt the Claude API includes automatically when tools are present.

The more precise figure depends on the model: about 4,590 tokens on Claude Sonnet 5 and about 4,520 on the other supported models. One line is enough in the estimate. Screenshots and tool results consume further tokens on top.